`plugin_name_taken`, `registration_pending`, `scan_failed`, `scan_pending`, `skill_name_taken` and `unsupported_charset` each have error and details types in the Anthropic TypeScript SDK. In version 1.21.0 (2026-12-14), those types lost their Beta prefix and moved out of the beta namespace, a change that affected beta callers. In the same release, the target of a plugin installation setting stopped having an `organization_member` variant.